A construction project lead is about to ask Claude for a page summarizing site progress. He isn't sure whether to assign someone to maintain it or to let it go after Friday.

The Claude Code team settles this with one question, asked before Claude builds an artifact (anything Claude makes for you): "How long will this artifact remain relevant?" Kevin Martin describes the practice in his December 16, 2026 claude.com article. The answer determines how much care the artifact needs. A living artifact, one a team depends on, needs an owner and upkeep, which the Claude Code team often delegates to Claude through a routine, a task Claude runs on a schedule. An ephemeral artifact, which nobody will open next week, doesn't need that attention.

If the crew will depend on the page for months, he plans for an owner and upkeep. If it serves only Friday's meeting, he skips both.